A data engineer wants to start a long migration and step away, without approving every step by hand. She worries about what stops the AI from running something harmful while she is at lunch. Claude Code's auto mode addresses this with safeguards that check higher-risk actions before they run and block the ones they flag as risky. The check happens ahead of execution, so a flagged action is stopped before it takes effect. Anthropic attaches a caution: auto mode relies on classification systems and does not eliminate risk. Auto mode sits within a broader set of controls, since permission modes, allow and deny rules, and hooks let her decide what Claude Code runs with or without her approval.